A logged count of leftover Claude API tokens may not match an application's own tally to the last token, because the reported figure is rounded to the nearest thousand. The rounding applies to the input count in `anthropic-ratelimit-input-tokens-remaining`, the output count in `anthropic-ratelimit-output-tokens-remaining`, and the count in `anthropic-ratelimit-tokens-remaining`. For the number of requests still available ahead of rate limiting, the response header to read is `anthropic-ratelimit-requests-remaining`.